**Claude Code complained about my settings at startup and I chose to continue. Now I'd like to go back and see what exactly was wrong. Where do I look?**

Two commands cover it, and they answer different questions. Inside the session, `/status` shows which files are affected. From your terminal, `claude doctor` gives the details of each error and lists the settings entries that Claude Code rejected:

```bash
claude doctor
```

A practical order is to run `/status` first to learn which file needs attention, then `claude doctor` to learn which entries in it failed and why. `claude doctor` is also the command to use after a `claude -p` run ignores a setting, because such a run shows no dialog.